**`.claude/loop.md` and `~/.claude/loop.md`**

These are the two locations Claude Code checks for `loop.md`, the file that sets the default prompt for a bare `/loop`. Claude uses the first one it finds.

| Path | Scope |
| :- | :- |
| `.claude/loop.md` | Project-level; takes precedence when both exist |
| `~/.claude/loop.md` | User-level; applies in any project without its own |

If neither file exists, the loop falls back to the built-in maintenance prompt.